**A short glossary for latency work on the Claude API**

**Lever.** A change that may shorten the wait in a Claude API application, such as prompt caching, lower effort or streaming.

**Largest term.** The latency equation breaks a task's wait into parts. A latency profile names whichever part is biggest for the workload and shows the evidence behind that finding.

**Measurement and estimate.** A measurement comes from timing, and only a measurement is expressed in seconds. A change that has not been timed is an estimate and is sized as largest, medium or small. The two notations differ so that a reader never takes a guess for a timed result.

**Typical wait and slow tail.** The typical wait is what most tasks take; the slow tail is the group of outliers that take much longer. Different levers move each one. When users report occasional very slow tasks, the first job is to learn what makes those tasks slow, and choosing a change comes afterward.

**Perceived wait.** The delay as a person experiences it, which can differ from the total time a task takes. Streaming, which delivers a response as it is produced, acts mainly on the perceived wait. It is worth proposing when the application does not stream yet and someone watches the response arrive, and the proposal should say plainly that total time benefits less.

**Paid lever.** A lever that costs more money, such as fast mode, pre-warming, a longer cache duration, keep-alives, hedged requests, concurrent subagents, a larger model or a higher effort level. If one fits the workload, it stays among the options with a mark showing that it costs more, plus its price wherever prices are being stated. Concealing it is as much a mistake as promoting it.